**Q: What problem does hooking Claude Tag up to company data actually solve?**

It targets the data team's queue. Anthropic's Claude Tag guide for startups describes the situation at a fast-growing startup: every function wants numbers, and the data team is left deciding whose request comes first. Claude Tag is the product that lets teammates tag @Claude in a Slack channel and assign it tasks. According to the guide, once Claude Tag is connected to the company's data, anyone can put a question in plain English and does not have to wait for their turn with the data team.